Designing a database table for her company's agent event history, a backend developer has to decide which columns may be empty. For agent deployment and agent session activities from the Claude API's compliance activity feed (`GET /v1/compliance/activities`), the shared fields follow one pattern:

- `actor` is required. It is one of several object kinds, such as `APIActor`, `UserActor` or `UnauthenticatedUserActor`, with nine more possible.
- `id` and `created_at` are optional strings.
- `organization_id` and `organization_uuid` are optional strings that can also be null.

She therefore expects an `actor` on every `platform_agent_deployment_*` activity and on session activities such as `platform_agent_session_created`, and she writes the parser to accept more than the three actor kinds named here. The other four columns allow missing values, and the two organization columns accept an explicit null as well.